Before production switches to a cheaper Claude API configuration that won on an eval, that configuration should be tried against live traffic. Expect production spend to be about twice its normal level for as long as the trial lasts, and treat that expense as a separate item to approve. After the switch, the eval stays in operation. This pre-cutover trial on real traffic is known as a shadow-run.